**I hooked Gmail up to Claude a while back. Is that the same kind of "connector" our admin talks about for Claude Tag in Slack?**

They're different. What you added is a personal connector: a tool that you add to your own claude.ai account, such as Gmail, Google Drive, or a custom MCP server. Yours are listed under **Customize > Connectors** at `claude.ai/customize/connectors`.

Your admin means Claude Tag connectors. An Owner or a Claude Tag admin adds those on the **Claude's connectors** tab under **Claude's access**, and their credentials belong to the agent identity (the service accounts Claude acts with) rather than to any user. You add the personal kind yourself, and an admin adds the Claude Tag kind.